A wave in `/math-proof:siege`, a skill of Anthropic's math-proof plugin, is the set of queries that the judge sends to workers in one round. It shrinks once a complete written proof or refutation of the [GOAL] claim is in hand: it then holds the required verify queries plus at most 2 others, aimed at what the final proof document needs, such as a corollary's full write-up, the proof of a lemma that was only cited, or an independent second proof. If the judge raises the goal in that step, the wave does not shrink. The verify queries still go out, and the rest, up to the cap, targets the new OPEN [GOAL] line.